Here is the full text of the sample prompt for complex research that Anthropic provides for Claude's latest models, such as Claude 4.6 and later:

```text
Search for this information in a structured way. As you gather data, develop several
competing hypotheses. Track your confidence levels in your progress notes to improve
calibration. Regularly self-critique your approach and plan. Update a hypothesis tree or
research notes file to persist information and provide transparency. Break down this
complex research task systematically.
```

It is intended for complex research tasks, where the structure helps Claude work methodically through large corpora and critique its findings iteratively.